**Which database connection answers?**

Femi works on an analytics dashboard. Months ago he connected Claude Code to a database for use in all his projects. His current team's repository shares a connection under the same name, and his queries now reach the team's database instead of his.

These connections are MCP servers, which give Claude tools and data access for external services. When servers share a name, only one applies. If the organization deployed one through managed settings, that one is used. Otherwise Claude Code ranks them:

1. The server you added for yourself in this project
2. The project's shared server
3. The server you added for all your projects

Femi's server sits in third place, behind the team's. To have his own version used under that name here, he can add it for himself in this project, which ranks first.